When a Claude Code skill grows large, its author needs a way to keep it organized. Skills are written guidance that Claude Code applies on its own to matching requests, and bigger ones can be structured by three means taught in Claude Academy's "Introduction to agent skills" course: executable scripts, reference files, and progressive disclosure.